Claude Models on Google Cloud (Anthropic managed), the Anthropic-operated Claude API reached through a Google Cloud project, has a first-time setup with three parts. The team needs a Marketplace subscription, it needs to enable two services, and it needs an Anthropic organization. Billing for the platform runs through Google Cloud Marketplace, while Anthropic operates the API.